**How often Claude Code refreshes dynamic telemetry headers**

Dynamic headers for Claude Code's OpenTelemetry export are refreshed every 29 minutes by default, or 1740000 ms. A deployment that needs a different refresh period, such as 15 minutes (`900000`), supplies it as a millisecond count. The environment variable that holds this count is `CLAUDE_CODE_OTEL_HEADERS_HELPER_DEBOUNCE_MS`.

```bash
export CLAUDE_CODE_OTEL_HEADERS_HELPER_DEBOUNCE_MS=1740000  # the default
```